With other accounts blocked, standard Claude Desktop sometimes fails to move a signed-in account into an organization that it's allowed to use. The app retries by itself, and a person who'd rather act has two options: reopening the app, or logging out and signing back in. On screen, this situation reads either "Waiting to switch to the required organization" or "Couldn't switch to the required organization".